The `/demand-received` skill, in the litigation-legal plugin of Anthropic's claude-for-legal repository, closes its merit assessment of an inbound demand letter with a triage rating. The scale has four levels: substantial merit, debatable, weak, and frivolous. The skill tells Claude how to deliver the rating and explains why: "Be blunt. The user is triaging, not writing the brief."